A team-lead dashboard at a robotics company should show Claude caps for just two engineers. The developer is building the URL by hand and wonders whether to join their IDs with commas.

Commas are not the format that the Spend Limits API uses. In this API, which serves Claude Enterprise organizations only, list parameters in the query take bracket notation: the parameter name is followed by `[]` and repeated once for each value. Two user IDs are written like this:

```text
user_ids[]=user_01AbCdEfGh&user_ids[]=user_01JkLmNoPq
```

A third engineer would add another `&user_ids[]=` pair carrying that person's ID. The API's other list filters, `period[]`, `status[]`, and `actor_ids[]`, follow the same pattern of one bracketed name per value, so a single URL-building helper in the dashboard can serialize all of them.